A podcast-summary service measures request size before sending long transcripts, using the beta token counter with its output schema attached. On the `anthropic` Python SDK 1.x the call breaks. The developer tries swapping the schema dict for the Pydantic class `Summary`, which works on other helpers, and that does not solve it.

The two token counters differ. The non-beta `messages.count_tokens()` takes `output_format=Summary` in 1.x, with a class as the value. `beta.messages.count_tokens()` only ever accepted the dict form, and in 1.x it has no `output_format` parameter at all. On the beta method, the schema belongs in `output_config` under `format`:

```python
client.beta.messages.count_tokens(
    ...,
    output_config={"format": {"type": "json_schema", "schema": Summary.model_json_schema()}},
)
```

If the call already has an `output_config`, the `format` key is merged into it.